**Can a webhook tell me that a user profile was banned?**

Not while these deliveries aren't live. If you need to know which of your user profiles Anthropic has restricted or banned, list the profiles by enforcement status, and treat absence from those lists as meaning there's no open action. The organization webhooks beta on the Claude API does accept an endpoint subscribed to the two matching event types, `user_profile.enforcement_action_opened` and `user_profile.enforcement_action_resolved`, yet Anthropic sends neither one to it.